**Q: If my srt-proxy decider supplies a credential, I assume whatever auth the client sent gets dropped first. Correct?**

Correct. When an allow verdict in Anthropic Sandbox Runtime's `srt-proxy` carries a credential, every credential header the client sent is removed first: `authorization`, `proxy-authorization`, `cookie` and `x-api-key`, in any spelling. The decider, the separate process that approves requests, supplies the replacement through two fields. `cred` names the credential's class, and `credential` carries the value, which is 1–8 KiB of printable ASCII with no spaces. Both must be sent or neither, and the credential is for that one request.

```json
{"t":"verdict","id":7,"action":"allow",
 "cred":"api","credential":"<1-8 KiB of printable ASCII, no spaces>"}
```